**Running the secret store check on Kubernetes, Compose or Arm**

How you test the secret manager of self-hosted Claude Managed Agents depends on where the server lives, since the check needs the server's environment. A Kubernetes deployment uses a Job under the server's service account. A Docker Compose stack uses the server's container, and on Arm the path has `linux_arm64` where x86 commands have `linux_amd64`:

```bash
docker compose exec cma-server /opt/cma-server/bin/linux_arm64/cma-server validate-store -config /etc/cma-server/config.yaml
```

A host install runs `./cma-server validate-store -config /etc/cma-server/config.yaml` directly. In all three cases the subcommand is `validate-store`.